Every afternoon, Hal packs vinyl records for his online store and drops the parcels at the post office. Buyers who paid through PayPal often write to ask where their package is. He wonders whether an AI assistant working with his payments account has any way to deal with delivery information, or only with money.

The PayPal MCP server in the Claude marketplace lists two tools for shipment tracking: `create_shipment_tracking` and `get_shipment_tracking`. Judging by the names, the first fits the moment Hal sends a parcel and wants tracking created for it, and the second fits the moment a buyer asks and he wants the tracking retrieved. They appear in the same tool list as the order, invoice and refund tools. The server, listed under the name PayPal, enables AI agents to interact with the PayPal platform and can be added to Claude.